After settling on a card style with sliders, a museum's digital coordinator, Lucía, has to pass the result along. She wonders whether she will get a bare list of numbers or something that also conveys the look she wanted.

The design-playground template of the playground skill (Playground plugin, GitHub repository anthropics/claude-plugins-official) covers the prompt output, the text a user copies out of the interactive HTML page. It tells Claude to frame that text as a direction to a developer, not a spec sheet. Its sample reads:

> "Update the card to feel soft and elevated: 12px border-radius, 24px horizontal padding, a medium box-shadow (0 4px 12px rgba(0,0,0,0.1)). On hover, lift it with translateY(-1px) and deepen the shadow slightly."

The sample states the intended feel first, then concrete values for border-radius, padding and box-shadow, and finally the hover behavior.